An engineering director at a tour operator assumes that the model with the quickest tokens will finish trip plans soonest, yet production logs show seven turns for a typical itinerary. Anthropic's "A guide to the anatomy of effective commerce agents" (September 2, 2026) argues that the assumption can be wrong. Smarter models can complete a task in fewer turns because the agent plans and issues its tool calls more efficiently, and that often outweighs their slower tokens.

The guide offers a rule of thumb. If queries skew complex, or production shows more than about five turns per task, "the faster model is frequently the smarter one." Seven turns is past that mark. Which model wins still depends on traffic, so the director should choose by a sweep, running candidate models and configurations through the team's eval suite.